On models that accept manual extended thinking in the Claude Messages API, the caller fixes how many tokens Claude may spend reasoning internally. A bigger allowance can make analysis of complex problems more thorough. Two bounds apply: 1,024 is the minimum, and the allowance has to stay below `max_tokens`, a limit that thinking tokens count toward. The allowance is set with `budget_tokens`, shown here at its smallest valid value:

```json
{
  "max_tokens": 2048,
  "thinking": {"type": "enabled", "budget_tokens": 1024}
}
```